Ahead of a launch, the developer of a trivia-night question writer wants higher limits on the Claude API. His plan is to run extra test jobs until the credits from his Claude Max subscription are gone each month, expecting the spending to promote his organization.

The test jobs won't help. API credits included with Max, Ultra, and Team plans don't count toward moving an organization to a higher usage tier.

Linking a Claude Console organization to an eligible plan does set a floor: at least the Start tier, or at least the Build tier when monthly credits are over $200 USD. Max provides $100 USD a month, so his floor is Start. Beyond that minimum, claiming the credits leaves the usage tier unchanged. The extra jobs would only drain his balance and count toward the organization's monthly spend cap.